"Confirm Integration Surface" is the first check in the Meeting SDK macOS 5-Minute Preflight Runbook, part of the partner-built Zoom plugin in the anthropics/knowledge-work-plugins repository. It asks the developer to confirm that the integration is a Meeting SDK embed path for macOS, and not only a REST `join_url`. The same check notes that wrapper platforms, namely Web, React Native and Electron, require extra runtime and bridge checks.